**Day one after enablement: nothing to verify yet**

Enabling Access Transparency does not by itself create your organization's transparency log, a beta feature. The log comes into being with the first Access Transparency event Anthropic records for you. A verification job started earlier finds only `404` responses and cannot finish, which Anthropic's verifier `axt-verify` reports as exit status `3`. That outcome is normal in this early period. The picture changes once the job has passed at least one time: from then on, escalate a `3` that keeps recurring.